**Q: So the structure predictor I kept out of my Binder Gauntlet session gets used afterwards as an independent test of the panel. Have I got that right?**

You have. Anthropic's Binder Gauntlet guide calls this the held-out check, and it is step 6 of Route A, the route that runs Claude Code on a GPU machine you control. Budget about half a GPU-hour. Ask Claude to refold both the final panel of binder designs and the controls, using the predictor that was kept out of the session. Have it add the result to section 1 of the validation dossier, the binding-evidence section, as the independent check. Then act on the outcome: drop any design that this check disputes.